If Anthropic rejects an AWS KMS key while you are adding it on Claude Platform on AWS, check two things. One is whether the pasted ARN belongs to an alias rather than to the key. The other is whether the key is multi-Region. CMEK (customer-managed encryption keys) accepts neither. What it needs is a single-Region key, identified by the key's own ARN in the Claude Console field called **KMS key ARN**.